**Legal Builder Hub: Purpose and Components**

Legal Builder Hub is a plugin listed in the Claude marketplace at claude.com/marketplace/plugins/legal-builder-hub. It works with community legal skills, meaning skills for legal work that the community has built. According to its listing, the plugin finds these skills, evaluates them, and installs them, and a security review gate comes before anything lands in the user's environment.

Seven components appear under "What's included": auto-updater, cold-start-interview, customize, disable, registry-browser, related-skills-surfacer, and registry-sync. Two of them show how a user comes to have community skills installed in the first place.

The first is cold-start-interview, a practice-profile interview. It asks what kind of lawyer the user is, then recommends a starter pack of community legal skills and installs it. Its description makes a broad claim for the role: "This IS the cold start for the whole ecosystem."

The second is registry-browser, which serves a user who wants to look for skills directly. It searches the watched registries, that is, the registries of community skills that the hub is set to follow, and returns matches along with their descriptions. Before an install, it offers to display the skill's full SKILL.md file, so the user can read the whole text and not only the short description. Saying "browse" or "search skills" calls it up.

The two routes differ in who takes the lead. In cold-start-interview, the plugin asks about the user's practice and proposes a pack. With registry-browser, the user starts the search and inspects what comes back.